Linkage is the minimum bar that Anthropic's "The AI-native SDLC playbook" sets for letting markdown artifacts coexist with legacy tracking systems such as Jira. Under linkage, all artifacts note the record ID, and all legacy records contain the commit SHA of the markdown file. The playbook calls it a good place to start when transitioning to the AI-native software development lifecycle, with the accepted cost that there are two sources of truth.